**Worked example: a report drafted with the Word (By Anthropic) extension**

Consider a user on macOS who wants Claude to revise an existing report in Microsoft Word and produce a PDF copy. The user has added Word (By Anthropic), an extension from the Claude plugin marketplace that lets Claude create, edit, format and manage Word documents on macOS.

Step one comes before any document work. The extension drives Word by way of macOS AppleScript automation, and it cannot access Word until the user grants explicit permission. That permission is requested through macOS security prompts, so the user approves them first.

With access granted, Claude has nine tools available from the extension. A tool here is a named action the extension offers to Claude. Judging by their names, they line up with the task as follows:

1. `open_document` to bring up the existing report.
2. `get_document_text` to read what it currently says.
3. `replace_text` to change outdated wording, and `insert_text` to add a new paragraph.
4. `format_text` to adjust how passages look.
5. `save_document` to keep the changes.
6. `export_pdf` to produce the PDF copy.
7. `close_document` to finish.

That sequence uses eight of the nine tools. The remaining one, `create_document`, would fit a different request, one where the user wanted a new document instead of a revision to an existing file.